**We have several workspaces in our Anthropic organization. If I create a webhook with `POST /v1/organizations/webhooks`, which workspace does it end up attached to?**

None of them. What that Claude API call creates is an organization webhook endpoint, and it belongs to the organization as a whole, not to any one of its workspaces. You can see this in the request itself: the body takes `enabled_events`, `url`, and optionally `name` and `description`, with no workspace among the parameters.

The limit on these endpoints is also counted per organization, at 32 in total. The feature is in beta, needs the `anthropic-beta: webhooks-2026-10-07` header, has to be turned on for your organization by Anthropic, and is unavailable to organizations with HIPAA readiness enabled.